**Five beliefs about Claude API latency that need correcting**

**"Lowering `max_tokens` is how you make replies faster."** The parameter is a backstop. Latency advice may list it as an output limit, but it should be used only to catch runaway responses and not adjusted to tune speed.

**"A task budget is a deadline."** A task budget is a token allowance shared across an agent loop's requests and visible to the model. Its hold on seconds is indirect. Tightening it in the middle of a slow task has a further cost, since a mid-task change invalidates the prompt cache.

**"Time pressure in the prompt only matters for outliers."** Telling the model that time matters and showing it the elapsed time are both aimed at the typical task as well as the tail. The documented effect was measured with one placement of these prompt changes, and an application that places them differently cannot assume those figures. Pressure to finish can also cost quality, so run the eval.

**"The clock has to go inside the user's message."** A new message is preferred, specifically a mid-conversation system message on models that accept one. The in-message form, which puts the clock at the end of the newest user message, is the fallback for models that don't, and it leaves every earlier clock as it was sent.

**"Any slow request can be hedged."** A hedge starts a second attempt at a deadline and keeps the first result to arrive. Both attempts may do the work, which rules it out for any operation that is unsafe to run twice.